# Troubleshooting: leftover Claude Code worktrees

A worktree is a separate git checkout that Claude Code creates so parallel work doesn't collide. Most are cleaned up for you. When one remains, the cause depends on how it was created.

**Symptom: Claude Code asks about the worktree on exit instead of removing it.**
This is expected in three cases: `git status` shows changes, the worktree has new commits, or you gave the session a name through `-n` or `/rename`. Removal without a question is possible only for an unnamed session, in a worktree Claude Code created with git, with a clean status and no new commits.

**Symptom: worktrees from subagents or background sessions are still on disk.**
Left-behind worktrees of these two kinds can be removed automatically, but only after both conditions hold: they are older than `cleanupPeriodDays`, and they contain no work. A recent one, or one that still holds work, doesn't qualify. To view your background sessions on a single screen, run `claude agents` from the shell. That command is still a research preview.

**Symptom: a scripted run left its worktree behind.**
`claude -p` runs once and exits. A `claude -p --worktree` run ends without asking anything, so cleanup falls to you:

```bash
git worktree remove <path>
```

**Symptom: git refuses the removal because the worktree is locked.**
Unlock it, then repeat the removal:

```bash
git worktree unlock <path>
git worktree remove <path>
```